An `Anthropic::Client` object from the Anthropic Ruby SDK is threadsafe, meaning several threads can send Claude API requests through the same instance. Forking is more restricted: the instance is fork-safe only at a moment when it has no in-flight HTTP requests. The guarantee for threads does not extend across the library, since other classes in the SDK have no locks protecting their underlying data structure unless otherwise specified.